Forms that span several pages can drop the Zoom co-browsing session, cutting off the support agent who was helping the customer, when the customer moves from one page to the next. For this challenge, the Zoom plugin's Form Completion Assistant use case in anthropics/knowledge-work-plugins says to persist the session across page navigation, and it does so by enabling the option named `multiTabSessionPersistence`.

```javascript
const settings = {
  multiTabSessionPersistence: {
    enable: true
  }
};
```